Well into a security scan, a contractor named Lucia has to leave for the train. She wonders whether she can stop now and pick the work up tomorrow.

She can stop it, but she cannot resume it. In the `claude-security --tui` view of the Claude Security plugin for Claude Code, a stopped scan cannot be continued, and it usually has no report.

While the scan runs, pressing `q` brings up a request to confirm. Lucia presses `y` to stop the scan or `n` to let it continue. She should also be careful with `Ctrl+C`, because pressing it two times stops the scan as well. If she wants the findings, she answers `n` and waits. Once the scan has ended, `q` closes the view.